**My coworker's Claude Code says "Anthropic profile login expired", while mine says "Login expired" and mentions a profile at the end. Does the difference matter?**

Yes, the opening words show how Claude Code found the expired Anthropic credential profile. `Anthropic profile login expired` leads when the profile was selected with `ANTHROPIC_PROFILE`. `Login expired` leads when Claude Code discovered the profile in your configuration directory and its auth mode is `user_oauth`.

In your case, run `/login`. A working `/login` takes precedence over a discovered profile, and Claude Code then authenticates with your claude.ai account.

Older versions word the discovered-profile case differently. From v2.1.234 until v2.1.277 it read `Anthropic profile login expired · Run /login to use your claude.ai account instead, or re-authenticate the profile`, and before v2.1.234 it used the `Re-authenticate your Anthropic profile` form.